**Q: A project tracker I want to try has a "Continue with Claude" button on its sign-up page. What is that, and can I use it if I've never had a Claude account?**

That button lets you sign up for and sign in to another company's app with your Claude account, which leaves you one fewer login to keep track of. Apps label it either "Sign in with Claude" or "Continue with Claude."

A Claude account is required, but you don't need to have one in advance. You can create it at the point where you're asked to log in.

Signing in to other apps with Claude is in beta, and only some apps offer it, so you won't find the button everywhere.